A new hire at a bakery chain is told that the production-forecast writer calls the Claude API as `svac_...`, and asks for its password in order to sign in to the Claude Console as the bot.

No such password exists. The identifier belongs to an Anthropic service account, a named, non-human identity inside the organization that has no email, no password and no Console login. It is the principal that a credential acts as: either a service account key or a federated token from Workload Identity Federation.

This differs from a workspace API key, which is itself the credential. A service account has credentials. If the chain gives its forecast writer and its supplier-email drafter separate service accounts, each workload authenticates under a name, and it becomes easier to audit which workloads acted as which service account.